A Lead Maintainer who wants to change the governance of the Model Context Protocol (MCP) project cannot move straight to a vote. At least five days of comment must pass first, and the decision is then made by the Core Maintainers in a vote that is recorded. The proposal they consider has to be written down, give a clear rationale, and contain specific wording that shows how the existing provisions would be modified. These four conditions are set by SEP-2085, dated 2025-12-05, a Final proposal preserved as the accepted design.